Testing whether a computed descriptor tracks real expression or solubility requires laboratory data on de novo designs, and public collections of that kind exist, Proteinbase among them. A customer entitled to use one could run the calibration, provided the dataset's terms are checked for that use beforehand. No such calibration was performed for any descriptor in Anthropic's binder-gauntlet back-tests, whose page lists it among the things not computed.